**A pairing session: reading errors from requests that carry a Claude user profile ID**

*A senior engineer and a new hire look at logs from a gateway that sends Claude requests through Amazon Bedrock and Claude Models on Google Cloud (Google managed). Every request carries the ID of a user profile, which represents an end customer.*

**New hire:** This Google Cloud request came back `400` right after our serializer change.

**Senior:** Look at the `anthropic-user-profile-id` header. The Google managed platform rejects a malformed ID with a `400`, and this one got mangled.

**New hire:** Would Bedrock have caught it?

**Senior:** Yes, on the requests that can carry a user profile ID. Bedrock returns `400` for a malformed ID there too, though the ID sits in the body.

**New hire:** Then everything that succeeded had a correct ID.

**Senior:** No. On either platform, a success doesn't confirm that the ID matches one of our profiles.

**New hire:** I assumed Claude validates it everywhere.

**Senior:** It depends on where you call. Some platforms check the ID on every request. These two can return a successful response without confirming the match.

**New hire:** Here's another failure. The ID is intact and it's one we created, but this customer's requests are refused.

**Senior:** See whether the profile has an open restriction or ban. Both Bedrock and the Google managed platform can refuse requests for such a profile. If the profile had been created on Claude Platform on AWS, I'd add a caution: profiles there don't always report restrictions or bans.

**New hire:** So format first, then enforcement status, and our own records for ownership.

**Senior:** That's the order I use.